**SDK tracing for Managed Agents on Microsoft Foundry or Bedrock?**

*I assumed that Anthropic SDK tracing covers the same APIs everywhere, since it works with every model. True?*

Model coverage and API coverage are separate questions. OpenTelemetry tracing in the Anthropic SDK, which emits spans for the SDK's requests, does work with every Claude model. The list of APIs depends on the platform, though. On Amazon Bedrock, Amazon Bedrock (bedrock-runtime), Claude Models on Google Cloud (Google managed), and Microsoft Foundry, SDK tracing is listed as available for the Messages API alone, with all models. Managed Agents is not listed for those four. The platforms that list Managed Agents for SDK tracing are the Claude API, Claude Platform on AWS, and Claude Models on Google Cloud (Anthropic managed).